**Q: Which groups of participants does Anthropic's clinical-trial-protocol skill have Claude define for the statistics part of a protocol?**

In the anthropics/healthcare repository, the skill's Step 4 reference file, `04-protocol-operations.md`, covers this as protocol Section 9.3, Populations for Analyses, at about 50 lines. Claude is told to define three populations: Intent-to-Treat (ITT), Per-Protocol (PP) and Safety. Two more are included if applicable: modified Intent-to-Treat (mITT) and Evaluable.

The file also assigns each analysis its population. Primary efficacy analyses use ITT, or mITT if the protocol specifies it. Safety analyses use the Safety population, and supportive efficacy analyses use the Per-Protocol population.